# Worked example: onboarding one customer with a user profile (Claude API, Python)

A company signs up to buy Claude API access through your gateway. Your system knows it as `cust-8f2a1c`, and it is based in the United States. You have no contact email yet. The goal is a user profile, the record that lets Anthropic distinguish this customer's traffic from everyone else's.

**Choose the fields.** Because the customer buys API access, `access_type` must be `passthrough`; this is the only case in which a field is required. The rest are optional: `name`, `metadata`, and, within `external_user_details`, `entity_type`, `country`, `reference_id`, `onboarded_at`, `account_status`, `name_hash` and `email_hash`.

Two of those are known. `reference_id` takes your stable identifier for the customer, which need not be unique. `country` is `US` because the customer is there; your own location is irrelevant. `email_hash` is left out: anything written to `external_user_details` can be swapped for another value afterward but can't be cleared, so a stand-in value is the wrong choice.

**Create it.** The SDK call below creates the user profile, the operation exposed as `POST /v1/user_profiles`.

```python
import anthropic

client = anthropic.Anthropic()

profile = client.user_profiles.create(
    access_type="passthrough",
    external_user_details={"reference_id": "cust-8f2a1c", "country": "US"},
)

print(profile.id)
```

The printed ID looks like `uprof_011CZkZCu8hGbp5mYRQgUmz9`, and the fields you skipped in `external_user_details` come back as `null`.

**Store it.** Save the opaque ID on the customer record. Running the snippet again would create a second user profile, even with the same `reference_id`.

**Send and verify.** Every request you make for this customer carries the stored ID. The last step is to check that the customer's requests include it.